`uv run stockpilot --agent starter "<question>"` runs a session with the deployed agent in Anthropic's StockPilot workshop, for example:

```bash
uv run stockpilot --agent starter "What's the stock for SKU-0042 at WH-EAST?"
```

After a refresh, the session appears under the agent in the Console. Opening it shows the full transcript: every tool call, every Bash command run in the sandbox and the skill files loaded. The workshop treats that transcript as its debugging surface, because the eval CLI reports PASS/FAIL while the Console shows why.